**`claude_code_metrics` and `cowork_metrics` in Get Plugin Usage**

Rows from the Claude API's Get Plugin Usage endpoint (`/v1/organizations/analytics/plugins`) include two per-product objects, `claude_code_metrics` and `cowork_metrics`. Each holds a field named `distinct_session_plugin_used_count`:

```json
"claude_code_metrics": {
  "distinct_session_plugin_used_count": 0
},
"cowork_metrics": {
  "distinct_session_plugin_used_count": 0
}
```

The first counts distinct Claude Code sessions in which the plugin was invoked, and the second counts distinct Cowork sessions. Either value is null on aggregated rows where a distinct count cannot be computed.